**Q: My script path is absolute and the server is built, yet Claude for Desktop still doesn't launch my Node MCP server with `"command": "node"`. What else can I try?**

Try the full path to the `node` executable. In `claude_desktop_config.json`, the file where Claude for Desktop's Model Context Protocol servers are configured, the `command` field names the program that launches the server, and it may need that full path in place of the bare word `node`. On macOS or Linux, find it with:

```bash
which node
```

On Windows, run:

```powershell
where.exe node
```

Put the path that the command prints into `command`, save the file, and restart Claude for Desktop.